**Tools available to personal Microsoft accounts in Claude's Microsoft 365 connector**

The personal account option of Claude's Microsoft 365 connector links an account such as Outlook.com, Hotmail, Live, or MSN to Claude. It is offered on Free, Pro, Max, and Ultra plans and isn't shown on Team and Enterprise plans. A personal account receives the connector's tools with these exceptions: the Teams tools, `chat_message_search`, `find_meeting_availability`, `outlook_find_available_time`, `outlook_create_filter`, `outlook_delete_filter`, and `outlook_set_vacation`. Tools outside that list remain available to the personal account.